**`tools.agent_toolset_20260401.configs.web_fetch`**

`tools.agent_toolset_20260401.configs.web_fetch` holds the configuration of the `web_fetch` tool in `anthropic_beta_bedrock_agent`. That data source, part of the public beta Anthropic Terraform provider, retrieves a Managed Agents agent on Amazon Bedrock. The config has six attributes, all read-only: `allowed_domains` and `blocked_domains` are lists of strings, `enabled` is a Boolean, `max_content_tokens` is a number, and `permission_policy` and `url_sources` are nested Attributes values.

```
allowed_domains     (List of String)
blocked_domains     (List of String)
enabled             (Boolean)
max_content_tokens  (Number)
permission_policy   (Attributes)
url_sources         (Attributes)
```